**We just added Claude to a Slack channel. What's a quick test that it's live?**

Send this in the message box of that channel:

```text
@Claude what can you access from this channel?
```

The test tells you two things about Claude Tag, which is Claude working in your Slack workspace. Getting any reply confirms that Claude is running in that channel. The content of the reply tells you what Claude can reach from there, which is useful because an admin sets that access for each channel. Run the check in a channel that Claude has already been added to, since it works only in those.